Parcha, a company that supplies AI customer due diligence to banks and fintechs, recognized a need beyond its enterprise clients. Compliance analysts at every institution spend hours conducting open-source research on businesses and individuals using Google. Anthropic's case study on Parcha lists three drawbacks of this work: it is time-consuming, unauditable and difficult to standardize.